**Q: My admin sent me a workspace ID for Claude on Google Cloud and said "you're good to go." What's left for me? I might only use Claude Code.**

Each developer who calls Claude Models on Google Cloud (Anthropic managed) does four steps in their own terminal, in this order:

1. Set the project in gcloud.
2. Grant the account `roles/claude.user` on the project.
3. Sign in with Application Default Credentials.
4. Set two environment variables, which give the SDK client the project ID and workspace ID.

If Claude Code is all you want, do steps 1 to 3 and then connect Claude Code. You can skip step 4 because Claude Code reads the project ID and workspace ID from its own settings file.